An older link between Claude and a bakery chain's recipe database shows two oddities in one week. The Owner opens the MCP tunnel's page in claude.ai and finds no **Connect tokens** section. Then the developer's Helm deployment stops with this setup error:

```text
this release runs chart 2.x, and this is chart 3.x
```

Both point to one Claude Enterprise procedure, "Upgrading from research preview". A page without **Connect tokens** means that the tunnel comes from the research preview. The error leads to the same procedure when the team wants chart 3, which has `tunnel` in the chart address, and that move also takes a new `values.yaml`.

Upgrading isn't forced by the error. To stay on chart 2, the developer uses the address with `mcp-tunnel` and leaves `tunnel.connectTokenSecret` out of the values.